**Q: A teammate pasted me some ID for our Claude Models on Google Cloud (Anthropic managed) setup. How can I tell whether it's the workspace ID? I can't sign in to the Claude Console to check.**

Look at the prefix: workspace IDs on this platform begin with `wrkspc_`. A string that begins differently is some other value.

The ID is listed in the Claude Console, on the page reached through Settings > Workspaces. Since you lack Console access, someone who has it must look the ID up for you, so ask your teammate to confirm that this page is where the value came from. Once confirmed, put it in `ANTHROPIC_GOOGLE_CLOUD_WORKSPACE_ID`, the variable read by the platform's SDK clients (which are in beta) and by the `ant` CLI.